Reviewing Safety Cases falls to whichever party controls an eligible end customer's storage resources. A company that serves Claude through Amazon Bedrock and keeps the S3 bucket and KMS key itself takes on the review for that customer, while handing them to the customer moves the review there too. The company weighs this separately for each eligible customer when it chooses the bucket and key holder as an Enterprise Frontier Safeguards (EFS) platform.